**Does an ingress/egress chart from the claude-tag-oncall plugin show how close we came to our quota?**

It does, provided a limit exists. The plugin's charts reference says that the ingress/egress graph, its picture of traffic in and out at a boundary such as a region pair or a third-party API, draws the quota or capacity limit as a labelled line where there is one. The graph also marks the spike window. The stated reason for the limit line is that headroom, the room left beneath the limit, is usually the question being asked.